Halfway through a deployment task, an agent discovers that a step described in its reusable instructions no longer matches how the project builds. The lesson could wait for a developer to write it up later, but with Claude Fable 5 the model can fold it back in itself. Using what the current task has taught it, Claude Fable 5 does a good job of editing those instructions while the work is under way. The behavior is updating skills as it works.